**`subjectAltName` for the MCP tunnel server certificate**

`subjectAltName` sets the Subject Alternative Name (SAN) of the server certificate used by an MCP tunnel's proxy on Claude Platform (research preview). The SAN must include `*.<tunnel-domain>`. In the manual Docker Compose install, an OpenSSL extension file lists both the bare domain and the wildcard, along with `authorityKeyIdentifier` and `extendedKeyUsage`. `TUNNEL_DOMAIN` holds the domain copied from the Claude Console.

```bash
cat > data/tls.ext <<EOF
subjectAltName = DNS:${TUNNEL_DOMAIN},DNS:*.${TUNNEL_DOMAIN}
authorityKeyIdentifier = keyid,issuer
extendedKeyUsage = serverAuth
EOF
```